The developer of a podcast show-notes generator sends Claude API traces to a monitoring platform that accepts large payloads. Long episode transcripts arrive clipped, and he wants to allow more text for the spans that the API exports.

For OpenTelemetry tracing on the Claude API, a destination's content limit is set in the Console. The limit governs how much content each span, or step in a trace, can hold in Full content mode, and the default is 0.75 MB. The steps are:

1. While adding the destination, set **Span content** to **Full content**, the mode that includes prompts and responses.
2. In the **Traces** section, open **Advanced**.
3. Set **Maximum content size in MB**.

As a sizing guide, a full 1M-token context window needs about 4 MB. Spans from the Anthropic SDK use a setting in the SDK instead, `traces.max_content_bytes`.